Compiler errors pile up in a moving company's dispatch bot. Its Go developer copied an older Claude request, kept the `[]anthropic.MessageParam` and `[]anthropic.ToolUnionParam` slices, and added a remote tool server that holds customer tickets.

Reaching that server is the job of the MCP connector, a beta Claude API feature for using the tools of an MCP server. In the Anthropic Go SDK, such a request uses the beta types from top to bottom: `anthropic.BetaMessageNewParams` for the request, `[]anthropic.BetaToolUnionParam` for `Tools`, and `[]anthropic.BetaMessageParam` for `Messages`. The message helpers have beta versions too.

```go
response, err := client.Beta.Messages.New(ctx, anthropic.BetaMessageNewParams{
    Model:     "claude-opus-5-6",
    MaxTokens: 16000,
    Betas:     []anthropic.AnthropicBeta{anthropic.AnthropicBetaMCPClient2025_11_20},
    MCPServers: []anthropic.BetaRequestMCPServerURLDefinitionParam{
        {URL: "https://mcp.example.com/mcp", Name: "my-server"},
    },
    Tools: []anthropic.BetaToolUnionParam{
        {OfMCPToolset: &anthropic.BetaMCPToolsetParam{MCPServerName: "my-server"}},
    },
    Messages: []anthropic.BetaMessageParam{
        anthropic.NewBetaUserMessage(anthropic.NewBetaTextBlock("List my open tickets")),
    },
})
```

`MCPServers` and the toolset are both required, and they name the same server.